**Q: How do I pull project stats for one specific day?**

Pass the optional `date` query parameter to Get Project Usage, the beta Claude API endpoint `GET /v1/organizations/analytics/projects`. The value is a UTC date written as YYYY-MM-DD, and it can't be earlier than 2026-01-01. Because the day is a UTC day, it may not line up with your local calendar day. Send either `date` or `starting_date` (which requests a date range), never both in one request. The endpoint needs a Claude Enterprise plan and an API key with the `read:analytics` scope.

```bash
curl -G https://api.anthropic.com/v1/organizations/analytics/projects \
    -d 'date=2026-03-02' \
    -H 'anthropic-version: 2026-10-21' \
    -H "Authorization: Bearer $ANTHROPIC_API_KEY"
```